Suppose three people want to read Claude rate limits programmatically. The first works at a company with a Claude Console organization and can use that organization right away. The second has only an individual Console account, which can't create an Admin API key, so the first step is setting up an organization at `platform.claude.com/settings/organization`. The third belongs to an organization on the claude.ai Team plan, where the feature isn't available. These rules come from the Admin API, which includes the Rate Limits API.